For a comic-lettering service, a developer writes a debugging view that pairs each thing sent to the agent with its echo in the feed. The counts look inconsistent: some sends come back twice, some once, and one not at all.

All three outcomes are expected in Claude Managed Agents, and the `processed_at` field (the time an event finished processing) explains them:

- `user.message` and `user.interrupt` appear twice, first with `processed_at` as `null` while queued, then with a timestamp once processed.
- `user.define_outcome`, `user.custom_tool_result` and `user.tool_result` skip the queue. They are processed on receipt and echoed back already timestamped.
- A `user.interrupt` sent while the session is paused at its budget is accepted and ignored, so it never appears.

The debugging view should expect echoes according to event type, and should treat a timestamp on first sighting as complete.